**Q: Writing a parser for Anthropic's zero data retention (ZDR) eligibility file. What's the format, and are new versions deltas?**

They aren't deltas. Each version is one complete CSV file with its own ID, which starts with `elst_`. The file has a header row and two columns, `legal_name` and `domains`. Semicolons separate a company's domains, and some companies have none, so handle empty values. In Python:

```python
import csv

with open("eligibility_list.csv", newline="") as f:
    for row in csv.DictReader(f):
        domains = [d for d in row["domains"].split(";") if d]
        print(row["legal_name"], domains)
```

The list changes over time. When a new version comes out, check again any of your platform's customers who didn't match the previous one.